# `prefix_mismatch_behavior: "drop_block"` stops thinking block binding errors

`thinking.block_binding.prefix_mismatch_behavior` set to `"drop_block"` is the immediate remedy for the Claude API's 400 "bound to a different conversation" error, raised on preserved-thinking models such as `claude-opus-5-5` when content before a thinking block changed. It needs the beta header `anthropic-beta: thinking-binding-controls-2026-08-01`, and `type` is set to `"adaptive"`:

```json
{
  "thinking": {
    "type": "adaptive",
    "block_binding": {
      "prefix_mismatch_behavior": "drop_block"
    }
  }
}
```

SDK users call the beta Messages method and pass the beta. An error that continues to ask for the header means the header never arrived.